**Five mistaken beliefs about Claude Platform, corrected**

*"Claude Sonnet 5 got more expensive on September 1, 2026."* A rise to $3 / $15 USD per million tokens (MTok) had been scheduled for that day. It was cancelled on August 10, 2026, when the introductory $2 / $10 USD per MTok became the standard price.

*"Asking for fast mode is harmless, since the worst case is standard speed."* The outcome depends on the model. Claude Opus 4.6 falls back to standard speed, but `claude-opus-4-7` with `speed: "fast"` has returned an error since fast mode was removed for it on July 24, 2026. Claude Opus 4.7 stayed available at standard speed, and Claude Opus 5 and Claude Opus 4.8 were the migration targets for fast mode.

*"Any model can advise a Claude Managed Agents session."* An advisor, introduced August 7, 2026, must be at least as capable as the agent's own model. The session's primary thread consults it mid-turn for strategic guidance. It appears in the agent's multiagent roster as a `{"type": "advisor"}` entry naming the `model`.

*"Skills stored in GitHub need a separate loading step."* Since August 7, 2026, mounting the repository in a Claude Managed Agents session is enough, provided the skills sit in its root `.claude/skills` directory. They are discovered at session start and last for that session.

*"The Compliance API's `remote` paths serve sessions on employees' laptops."* They serve Cowork sessions started on claude.ai web or mobile, and launched in beta for Claude Enterprise organizations on August 3, 2026. `GET /v1/compliance/apps/sessions/remote` lists those sessions, and `GET /v1/compliance/apps/sessions/remote/{session_id}/messages` returns a transcript. Both need the existing Compliance Access Key with the `read:compliance_user_data` scope.